Mei runs a data-cleaning agent that launches slow jobs in the background. Her dashboard needs to show which job Claude is cancelling, but the parser she copied from an old project looks only for a shell identifier.

The built-in tool involved is `TaskStop`, which stops a background task. In the Python Agent SDK its input has this shape:

```python
{
    "task_id": str | None,  # The ID of the background task to stop
    "shell_id": str | None,  # Deprecated: use task_id instead
}
```

The current way to identify the target is `task_id`, which carries the ID of the background task to stop and is typed `str | None`. The older `shell_id` field still appears in the input shape, but it is deprecated in favor of `task_id`. Mei should switch her parser to read `task_id`.